Fetching per-user Claude Code metrics from the command line takes one cURL request. A Claude Console organization puts its Console Admin API key, created by an organization admin, in the `x-api-key` header and adds an `anthropic-version` header:

```bash
curl "https://api.anthropic.com/v1/organizations/usage_report/claude_code?starting_at=2025-09-08" \
  -H "anthropic-version: 2026-10-21" \
  -H "x-api-key: $ANTHROPIC_ADMIN_KEY"
```

The path in that URL, `/v1/organizations/usage_report/claude_code`, belongs to the Claude Code Analytics API.